**Q: My Claude Code sessions fill up fast whenever I ask for side jobs like a style check across the codebase. What should I use?**

Hand that work to a subagent. A subagent runs its own loop in a context that is isolated from your main session and returns a summary, so the side job doesn't bloat your main conversation.

The test is whether the task needs your full conversation context. If it doesn't, it suits a subagent. A style check is a good example. An `/audit` skill could even kick off security, performance, and style subagents that each work in isolated context. Either you or Claude can spawn one on demand for a task.